**Three questions that a structured outputs schema answers**

A developer writing a schema for structured outputs in the Claude API settles three things. Which fields exist and what type is each? That goes in `properties`, where `{"type": "boolean"}` means the value is always true or false and `{"type": "string"}` means text. Which fields must appear in every reply? Those names go in `required`. May Claude add others? No, and `additionalProperties` set to false says so. In Python:

```python
REPAIR_SCHEMA = {
    "type": "object",
    "properties": {
        "summary": {"type": "string"},
        "urgent": {"type": "boolean"},
    },
    "required": ["summary", "urgent"],
    "additionalProperties": False,
}
```